**Troubleshooting: a test load of a self-hosted Claude Managed Agents backup reports an error**

*Situation.* You are checking a database backup of self-hosted Claude Managed Agents by loading it into a second database with the `_restored` suffix, and the load fails.

*On Kubernetes,* the load command is:

```bash
age -d -i cma-backup.agekey cma_server-<old-version>.dump.age \
 | PGSSLMODE=require pg_restore -d '<connection-string-for-restored-database>' --no-owner --exit-on-error
```

Compare your setup with the requirements:

- Your `pg_restore` shares its major version with the database server.
- The connection string came from `migrate.database.url` in the server values file, or from `database.url` when the former is unset.
- You changed its database to `<database>_restored` and removed any password, which the command asks for.
- Any certificate path refers to a copy on this machine.

Once the cause is fixed, reset the target as a database administrator on the `postgres` database, then load again:

```sql
DROP DATABASE <database>_restored;
CREATE DATABASE <database>_restored OWNER <role>;
```

Run the `DROP` statement once more when the test is over.

*On Docker Compose,* keep the stack up, fix the cause, and rerun the command in the Compose directory. It drops any earlier copy itself. Don't substitute `$POSTGRES_USER` or `$POSTGRES_DB`, which the container provides.

```bash
docker compose exec -T postgres sh -c 'psql -U "$POSTGRES_USER" -d postgres \
    -c "DROP DATABASE IF EXISTS ${POSTGRES_DB}_restored" -c "CREATE DATABASE ${POSTGRES_DB}_restored"' \
  && age -d -i cma-backup.agekey cma_server-<old-version>.dump.age \
 | docker compose exec -T postgres sh -c 'pg_restore -U "$POSTGRES_USER" -d "${POSTGRES_DB}_restored" --no-owner --exit-on-error'
```

Success looks like `DROP DATABASE` and `CREATE DATABASE` with no error afterward. Then remove the copy:

```bash
docker compose exec -T postgres sh -c 'psql -U "$POSTGRES_USER" -d postgres -c "DROP DATABASE ${POSTGRES_DB}_restored"'
```